A privacy team that chooses not to fix a gap records the rationale and who accepted the risk under "Accepted gaps", while requirements with no gap go under "Already compliant", which supports the "we're mostly fine" message. Actual fixes are split between "Must-do before enforcement" and the lower-risk, non-blocking "Should-do", both using this table:

```markdown
| Gap | Fix | Owner | Due | Status |
```

Above these four parts sit the effective date, the enforcement start and a role-dependent work-product header from the plugin config's `## Outputs` section. Together they form the remediation plan of the reg-gap-analysis skill in Anthropic's claude-for-legal privacy-legal plugin.